An advisor gets her client letter back with findings and wants to know which ones stop her from sending it. The SEC compliance checklist in Anthropic's Claude for Financial Advisors plugin, a snapshot of the rules as of July 2026, sorts findings with a three-level verdict rubric.

**Fail** means the content, as written, violates a general prohibition or a specific rule requirement, and it must be fixed before sending.

**Flag** marks a likely problem, or one that turns on context the review doesn't have. A disclosure, qualifier or rewording may resolve it, and the review shows the fix.

**Note** means the text is acceptable as written but worth the reviewer seeing, with a best-practice improvement available.

She corrects every Fail before the letter goes out, then works through the fix shown with each Flag.